**Q: I'm poking around the local session endpoints in Anthropic's Compliance API for the first time. How do I find sessions and read one, and will the transcript start at the beginning or the end?**

A: By default it starts at the beginning, because a local session's transcript is returned oldest-first. The three endpoints are these:

```
GET /v1/compliance/apps/sessions/local
GET /v1/compliance/apps/sessions/local/{local_session_id}
GET /v1/compliance/apps/sessions/local/{local_session_id}/messages
```

The first lists local sessions across the organizations that the key may read. The second retrieves one local session by its `local_session_id`. The third, with the `/messages` suffix, reads the transcript of that one session.